**Worked example: a maintenance session with three Claude Code slash commands**

Priya maintains a service that calls the Claude API, and she has updated Claude Code to version 2.1.307. She has three chores, and each involves a slash command that was added or changed in October 2026.

Her first chore is bringing the service's code to a newer API version. She types:

```
/claude-api api-version
```

Claude Code 2.1.307 (October 21, 2026) added this command, which moves Claude API code to API version `2026-10-21`.

Next she wants to see what her usage warnings say:

```
/usage
```

Each warning is a single line that states a fix and names its source. She reads them and presses `f`, which applies the fixes. This format came with Claude Code 2.1.305 (October 20, 2026), and she could have found the same fixes in `/doctor` or in VS Code.

Her last chore is removing an old artifact:

```
/artifacts
```

At the delete confirmation she presses `y` out of habit, and the key does not answer the prompt. Version 2.1.305 changed the confirmation so that neither `y` nor `n` answers it. The keys are these:

| Key | Result |
|---|---|
| 1 or Enter | Keep the artifact |
| 2 | Delete the artifact |
| Esc | Cancel |

Pressing Enter would have kept the artifact, so she presses 2 to delete it.